**A dev server that the agent started is still answering requests, although we paused the agent. Shouldn't the pause have killed it? This is self-hosted Claude Managed Agents.**

Background processes aren't ended directly by a pause. They keep going until the session's container or pod ends, so your dev server stays alive as long as its sandbox does, and a sandbox can outlast the `paused` status in some cases.

The window can be longer if the worker runs outside a container or pod. In that setup, the processes can continue even after the worker itself has ended.

Either way, the fix is to stop the sandbox.